Years of sensor readings sit in cloud storage outside Domino, and a platform engineer at a wind energy company has to make them reachable from the jobs that his scientists run. He also has to work out how cloud credentials get passed along to those jobs.

In the Domino Data Lab plugin for Claude, the component for this is domino-data-connectivity, which covers connecting Domino workloads to external data sources. For files in AWS S3, it covers access via the Mountpoint CSI driver. For the credentials question, it covers credential propagation with AWS IRSA and Azure Entra ID. It also covers External Data Volumes. Both halves of his problem, reaching the storage and passing credentials, fall within this one component. He finds the plugin at claude.com/marketplace/plugins/dominodatalab and selects "Add to Claude".